**We tuned our effort level months ago on the previous model. For the upgrade, should I carry it over, omit it, or pick again?**

Pick again, beginning from the level recommended for the new model. The `effort` setting in a Claude Managed Agents (beta) agent's `model` field sets the model's effort level, and omitting it doesn't preserve your old choice. If the update leaves `effort` out, a default level for the new model applies, provided that model takes an effort level.

That default isn't guaranteed to match what you know from the Messages API, because it might differ from the model's default there. Send the level explicitly in the `model` object, for example `"effort": "medium"`, and try your choice on a copy of the agent before updating the live one.